**When my code answers a Managed Agents custom tool call, should it return our internal row handles or something else? And how many fields?**

Return semantic, stable identifiers, such as slugs or UUIDs, in place of opaque internal references. As for fields, include only those Claude needs to determine its next step. In Claude Managed Agents (beta), your code produces the custom tool's result, so its size is up to you. A bloated response wastes context and makes it harder for the agent's model, such as `claude-opus-5-6`, to extract what matters. If the agent looks up an article to see whether it is published, the slug and the status are the high-signal part, and the remaining columns can stay out.